A three-person team is standing up a minimal agent that updates a climbing gym's route-setting website from a repository. They have no monitoring stack, no company login system, and no secret store, and they want to know whether the server will try to reach such services anyway.

A self-hosted Claude Managed Agents server won't. An OpenTelemetry collector, single sign-on identity providers, a secret manager or key management service (plus the services that issue the server's credential for it), and any other service become destinations only once you configure them.

Apart from model-related services and OAuth token endpoints, the server's remaining connections are to its database, the MCP servers that you allow, the Git hosts that you allow for repositories that sessions use, and the OAuth authorization servers that you list for workload authorization grants. For the gym, that means allowing the website's Git host. These limits describe the server, not the workers that run agent commands.